Giving an agent memory in a Claude Managed Agents session has a timing condition: the attachment happens at session creation and cannot come later. The notes for coding agents in Anthropic's "Ship Your First Managed Agent" workshop, the AGENTS.md file, state it in one line: "Memory stores attach when a session is created, not afterwards."